**Finding an account known by two names**

Ten minutes before a renewal call, an account manager searches for a client and finds nothing. She suspects that the company is recorded in the Sequence billing system under a different name from the one she uses, and she wants the account details before dialing.

The Sequence connector for Claude can find customers and their aliases, meaning the alternative names or identifiers for a customer, and it can pull account details for context. Three of its tools cover this work:

- `listCustomers`
- `listCustomerAliases`
- `getCustomer`

With the connector added to Claude, she can describe the client in plain language and ask Claude to look up the customer, its aliases and its account details. She does not have to hunt through dashboards or exports to get that context.